**The `agent` setting and `claude agents`**

The `agent` field in Claude Code's `settings.json` became effective for sessions dispatched from `claude agents`, the agents view, in version 2.1.157 (May 29, 2026). From that release, dispatched sessions honored the value in the field. When a different agent was wanted, the `--agent <name>` flag overrode the setting:

```bash
claude agents --agent <name>
```